Work that needs to continue after a person steps away can be left with an Anthropic agent that has a cloud computer and a cloud browser of its own. A single running conversation is where the person writes to it, much as one writes to a teammate, and a message can set an objective instead of spelling out a simple task. The agent with this setup is Claude Duet, Anthropic's standalone app for proactive help at work.